A four-person studio lists the Claude API features it has shipped: an invoice classifier with forty worked examples in its prompt, a museum guide loaded with collection background, a nightly job that rewrites product blurbs under fixed instructions, and a language tutor whose chats run for dozens of turns. They want to know which of these send enough repeated text to be worth optimizing.

All four match the cases where prompt caching is especially useful. Prompt caching reuses an already processed prompt prefix, and it particularly helps prompts with many examples (the classifier), large amounts of context or background information (the guide), repetitive tasks with consistent instructions (the blurb job), and long multi-turn conversations (the tutor). For each one built on the Messages API, the team turns it on by adding `cache_control` to the request.